**My Inference hooks signature check never matches. I parse the JSON, dump it back to a string and hash that, and the data is the same, so what gives?**

The round trip through JSON is your bug, and it's one of the most common in verifying Inference hooks, the Claude Enterprise feature where Anthropic sends signed requests to your AI security server. The HMAC covers the raw body bytes, so re-serialized JSON that means the same thing can still hash differently.

Capture the body exactly as it arrived and compute the HMAC before parsing or re-encoding anything. Inside a Python `BaseHTTPRequestHandler`, with `message_id` and `timestamp` taken from the `webhook-id` and `webhook-timestamp` headers:

```python
body = self.rfile.read(int(self.headers.get("Content-Length", 0)))
payload = f"{message_id}.{timestamp}.".encode() + body
```

Parse the JSON after the signature passes.